Record a skill in Claude Cowork serves two purposes: it can make a new skill, and it can update an existing one. The feature works from a screen recording, which the user makes while walking Claude through a task. Claude turns the recording into a skill that repeats the user's steps, so the user does not have to write a skill file or a prompt.